`zoom_events_exhibitors:write` and `zoom_events_exhibitors:write:admin` are Zoom classic OAuth scopes (permissions an app requests) that share one description in the Zoom plugin's classic scopes reference: "View and manage exhibitor information for an event". Each is associated with the same three Zoom Events APIs, namely Create an exhibitor, Update exhibitor for an event and Delete an exhibitor. The Zoom plugin is part of Anthropic's knowledge-work-plugins repository.